A developer building a code-review bot for client companies finishes the safeguards setup, sends a test request to Claude, gets a normal answer back, and marks the rollout as done. His test checks only that a response arrived.

That test proves too little. On Claude Platform, a Messages API request travels through whichever workspace its credential acts on. If the credential points at the wrong workspace, the request can still succeed without Enterprise Frontier Safeguards (EFS). A successful reply therefore doesn't show that EFS applied.

The thing to verify is the workspace behind the credential. With CLI sign-in, `ant auth status` confirms it. A federation token whose rule covers several workspaces needs `workspace_id` in the token exchange. A credential for several workspaces needs the `anthropic-workspace-id` header. A Developer API key for one workspace takes the workspace from its scope.